**Approvals worked until we added an MCP tool to our Claude Managed Agents setup. Now some calls never reach our handler, which filters on `agent.tool_use`. What did we miss?**

The filter is too narrow. Three event types can ask for a permission decision: `agent.tool_use`, `agent.mcp_tool_use` and `agent.custom_tool_use`. A handler that watches only the first one skips requests from MCP tools and custom tools, and those calls keep waiting for a `user.tool_confirmation` that never gets sent.

Check all three types for `evaluated_permission === 'ask'`, the value that marks a call as waiting on your decision. With the TypeScript SDK:

```ts
for await (const event of stream) {
  if (
    (event.type === 'agent.tool_use' ||
      event.type === 'agent.mcp_tool_use' ||
      event.type === 'agent.custom_tool_use') &&
    event.evaluated_permission === 'ask'
  ) {
    // decide, then send user.tool_confirmation for event.id
  }
}
```